A new hire on a chess-coaching app finds two phrases in the team's notes, both about the model reasoning before it replies, and assumes they are synonyms. She drafts a settings slider on which coaches pick a number of reasoning tokens.

The two terms name different modes. Extended thinking is the manual mode found on earlier Claude models, where the developer sets `budget_tokens`. Adaptive thinking hands the decision about how much to think to the model, and the developer steers it with the effort parameter.

Her token slider matches the older, manual mode. Claude Opus 5.6, Claude Sonnet 5.6, Claude Fable 5.2 and Claude Mythos 5.1 use adaptive thinking that is always on, and Claude Haiku 5.5 uses adaptive thinking too. For those models, the slider should control effort.